# Briefing: Claude Voice Mode Update of July 23, 2026

**What was announced?** Anthropic updated voice mode, the feature for speaking with Claude in the Claude apps. From July 23, 2026, it ran on three models, Claude Opus, Claude Sonnet and Claude Haiku. It also gained access to a user's connected tools, with Gmail and Slack named as examples, and support for many more languages.

**What is it meant for?** Anthropic opened its announcement with the line "Some problems you can't type your way through." It named four such purposes: practicing for an important pitch meeting, deciding between multiple offers, reviewing one's own process out loud and brainstorming new ideas.

**Which languages can it speak?** On every plan, the languages available at the update included English, French, German, Hindi, Indonesian, Italian, Japanese and Korean, along with Portuguese (Brazilian), Spanish (Latin America) and Spanish (Spain). Anthropic says this lets people talk with Claude in the language they think in and switch mid-conversation.

**Will Claude notice which language a person is speaking?** No. Language detection is not automatic in voice mode. A user who wants to leave English must either ask Claude aloud or choose from the language picker in voice settings.

**Does an existing language preference apply?** It does not. Earlier language settings are not carried over, so voice mode needs its own language setting.